**How to join a session with the Zoom Video SDK for Windows**

These steps follow VSDK_SkeletonDemo, the simplest of Zoom's official Windows samples, as presented in the samples guide of the Zoom plugin's Video SDK Windows skill. The sample covers SDK initialization, JWT authentication, session join and leave, the Windows message loop and a basic delegate.

1. Create the SDK object with `CreateZoomVideoSDKObj()`.
2. Fill a `ZoomVideoSDKInitParams`, set its domain to `https://zoom.us`, and initialize.
3. Register your delegate, the object that receives SDK callbacks, with `addListener`.
4. Describe the session in a `ZoomVideoSDKSessionContext`: the name goes in `sessionName`, the JWT goes in `token`, and `audioOption.connect` is set to `false`. Pass it to `joinSession`.
5. Run the Windows message loop.

```cpp
IZoomVideoSDK* sdk = CreateZoomVideoSDKObj();

ZoomVideoSDKInitParams params;
params.domain = L"https://zoom.us";
sdk->initialize(params);

sdk->addListener(myDelegate);

ZoomVideoSDKSessionContext ctx;
ctx.sessionName = L"session";
ctx.token = L"jwt";
ctx.audioOption.connect = false;
sdk->joinSession(ctx);

while (running) {
    MSG msg;
    while (PeekMessage(&msg, NULL, 0, 0, PM_REMOVE)) {
        TranslateMessage(&msg);
        DispatchMessage(&msg);
    }
    Sleep(10);
}
```

The last step is the one the guide labels CRITICAL. The outer loop continues for as long as the app is running. The inner loop removes each waiting message with `PeekMessage`, hands it to `TranslateMessage` and then `DispatchMessage`, and ends when no message remains. The program then calls `Sleep(10)` before checking again.